**Reading the verdict and grader token use for a Managed Agents outcome**

After an outcome is evaluated in the Claude API's Managed Agents beta, one event holds the verdict (`result`) and a readable `explanation`, which names the failed criteria and the reasons when the verdict is `needs_revision`. The same event totals the tokens of every grader model request in that cycle under `usage`. To pair it with the event that opened the cycle, use `outcome_evaluation_start_id`; `iteration` has the same value on both, and `outcome_id` names the outcome. This closing event is `span.outcome_evaluation_end`.